Noor is building a Model Context Protocol (MCP) tool whose answers blend a licensed price feed with numbers from public company filings. The client application cannot tell the two apart, so her stopgap is to treat the whole result as restricted, even the public parts.

This falls under data handling, a topic of the MCP Financial Services Interest Group (FSIG) that examines what information a client needs when a tool result contains data subject to usage or redistribution restrictions. FSIG illustrates it with a question close to hers: "When a result combines licensed market data with a public filing, can the client tell which data the restriction applies to?" The question is an example for discussion and is not a predefined deliverable. Noor can share her experience in `#financial-services-ig` on the MCP Contributors Discord; legal interpretation is outside the group's scope.